Before a customer's bug email reaches engineers, the email-agent demo in anthropics/claude-agent-sdk-demos has AI extract the useful details. The TypeScript handler of the one-click action `forward_bugs_to_engineering` builds a prompt from the sender, subject and body. It passes that prompt, with `maxTokens` set to 1000, to `context.callAgent<string>` on its `ActionContext`.

```typescript
const analysisPrompt = `Analyze this bug report and extract:
1. Steps to reproduce (if mentioned)
2. Expected behavior
3. Actual behavior
4. User environment (browser, OS, version, etc.)
5. Error messages or screenshots mentioned

Bug Report:
From: ${email.from_address}
Subject: ${email.subject}

${email.body_text}

Provide the analysis in a structured format.`;

const analysis = await context.callAgent<string>({ prompt: analysisPrompt, maxTokens: 1000 });
```